Before leaving for a site visit, a landscaper starts a Claude Cowork task on her office computer to compare plant suppliers' websites. She wants to follow along from her phone, and since Cowork sessions run in the cloud, she figures she can quit the app.

She should leave Claude Desktop running. The task uses the built-in browser in Claude Cowork, the browser Claude operates in a side panel, and that browser lives in the desktop app. Claude Desktop needs to be open and online for Claude to use it, even though the session itself runs in the cloud.

With the app open and online, the built-in browser is also available in Cowork on web or mobile. She can keep steering the task she started on desktop from Claude Mobile or from Claude on the web.